Building a coding assistant on `claude-opus-5-6` with no web tools takes one cURL request in Claude Managed Agents (beta). The developer names the agent, picks the model, attaches the `agent_toolset_20260401` toolset, and posts the body to `/v1/agents`. With the `auto` policy shown, tool calls may pause for approval.

```bash
curl -X POST https://api.anthropic.com/v1/agents \
  -H "Content-Type: application/json" \
  -H "x-api-key: $ANTHROPIC_API_KEY" \
  -H "anthropic-version: 2026-10-21" \
  -H "anthropic-beta: managed-agents-2026-04-01" \
  -d '{"name": "Coding Assistant", "model": "claude-opus-5-6", "tools": [{"type": "agent_toolset_20260401", "default_config": {"permission_policy": {"type": "auto"}}, "configs": [{"name": "web_fetch", "enabled": false}, {"name": "web_search", "enabled": false}]}]}'
# -> { "id": "agent_abc123", ... }
```